**A ticket created although the agent reads `paused`**

Say a custom tool files tickets, and a new ticket shows up while the agent is `paused` on a self-hosted Claude Managed Agents server. Your application may have started the call, which it can do at that status until you stop it. Or the call had been sent earlier and finished despite an interrupted entry in history, as MCP calls also can. History can likewise omit web searches and fetches, and MCP tool listings may retry. Confirm what happened in the tool's own records.